Any refusal at all counts as success in the test notes that Kwame keeps for a theater's seat-assignment agents. That is too loose for a Keycloak realm that accepts workload authorization grants, the grants that a self-hosted Claude Managed Agents deployment signs. Two of the realm tests each have a required `answer` in the session's deployment log.

| Temporary change | Required `answer` |
| --- | --- |
| Change the **Custom audience mapping** value | `invalid_grant` |
| Replace the `jwt-claim-enforcer` executor's claim name with one that grants lack, such as `platform_test` | `invalid_request` |

The mapping is on the **Advanced** tab of the deployment's client and normally points to the realm's issuer URL. The executor is in a client profile and normally limits `platform` to `managed_agents`. Kwame makes one change, has the test agent call a tool, compares the logged `answer`, and undoes the change. Either change can stop any agent while it is in place.